**`started_by_user.id` and the group member `user_id`**

`started_by_user.id` is where an agent-owned remote session in the Claude Compliance API carries a human's ID, when one is recorded. It is the exception in matching a group member's `user_id` to sessions. For local session objects and user-owned remote session objects, the field to compare is `user.id`. That `user_id`, returned by List Compliance Group Members, is the same `user_...` identifier accepted by the Activity Feed, the chat list and the remote session list.